Mei builds a literature-search tool for a chemistry lab, in which a lead Claude agent starts helper agents as needed. She gave each helper its own stopwatch, so one started three minutes in is told that no time has passed.

The Claude Cookbook recipe "Multi-agent teams under latency pressure and budgets" (Python) creates one clock object per task, and every agent holds a reference to it:

```python
class TeamClock:
    def __init__(self, budget: float | None = None):
        self.start = time.monotonic()
        self.budget = budget

    @property
    def elapsed(self) -> float:
        return time.monotonic() - self.start
```

Because the clock belongs to the team, a helper spawned about three minutes in sees `[elapsed 182s]` on its very first turn instead of 0s. The optional budget, in seconds, sits on the same object. Under a 600-second budget that helper sees `[elapsed 182s / 600s]`, not a fresh 600 seconds of its own. The budget is displayed and never enforced.